**If Claude flags two posts out of twenty in one prompt, how does it tell me which two?**

Give every post an ID before sending it. Anthropic's Python example for batch moderation on the Claude API numbers the list with `enumerate(messages)` and wraps each message in an XML-like tag carrying that number:

```python
messages_str = "\n".join(
    [f"<message id={idx}>{msg}</message>" for idx, msg in enumerate(messages)]
)
```

The resulting `messages_str` goes into the prompt, which asks Claude for a JSON list of violations, each with an `id` field. That `id` corresponds to the message's position in the batch, so it works as an index into the same Python list you numbered.